**The HubSpot connector in new and existing threads**

The Claude Tag HubSpot connector behaves differently depending on the thread. A new thread in a channel where the connector is on picks it up with no extra step. An existing thread needs a prompt from the user, who asks Claude to use the service by name, which in this case means naming HubSpot in the request.